**Routing Bundle edits by the part that changed**

A tool that sorts Claude Tag Bundle edits into repository, plugin, and instruction changes can do so from a single Activity Feed field. An instruction edit is labeled `system_prompt_addendum`, a repository edit is labeled `github_installation_permissions`, and a plugin edit is labeled `plugin_ids`. The labels are found in `updated_fields` on the event `ccr_agent_proxy_profile_updated`. Claude Tag's API remains a beta that is limited to Claude Enterprise organizations.